**The 20-second cap on credential recovery in Claude Desktop on 3P**

To stop a slow credential helper from holding up a turn the user is waiting on, Claude Desktop on 3P allows at most 20 seconds when it re-runs the helper to recover a running session. Raising `inferenceCredentialHelperTimeoutSec` toward its 600-second maximum does not lift this limit. Authors of the helper, the token-printing executable set in `inferenceCredentialHelper`, should make its non-interactive route (cached token, refresh-token grant) complete well inside that window. A script recognizes these runs because the environment variable `CLAUDE_HELPER_CONTEXT` holds `mid-session-refresh`.